**Keeping a server from flooding a stranger's site**

Marek operates a busy Model Context Protocol (MCP) server. He realises that a malicious user could register somebody else's web address as the destination and turn his notifications into a flood. He had assumed that signing each delivery was enough.

Signatures stop deception but not flooding, since the victim still receives every POST. For webhook mode, the MCP Events Extension (SEP-3415, created 2026-10-05, status Final) counters this reflection and amplification DDoS with mandatory endpoint verification, which must happen before delivery is activated.

The verification result is cached per `(principal, url)`, where the principal is the authenticated caller, so one principal's verification does not waive the challenge for another. Marek also applies rate limits on subscribe requests and per destination. The consent handshake bounds attacker-induced traffic to one POST per `(principal, victim-url)`.